**We rewrite the system prompt mid-conversation on Amazon Bedrock with Claude Mythos 5.1 and never had trouble. I assume Claude Mythos 5.2 tolerates that too?**

That assumption can break your integration. Claude Mythos 5.2 returns a 400 error for a request that fails the prefix check, and on Amazon Bedrock that error is a breaking change from Claude Mythos 5.1.

The prefix check catches edits to earlier turns. It fails when `system`, `tools`, or earlier messages change mid-conversation and thinking blocks are then sent back, so your rewrite is at risk.

Run the prefix check test against `claude-mythos-5-2`: use the `thinking-binding-controls-2026-08-01` beta header with `prefix_mismatch_behavior: "drop_block"`, log `input_transformations`, and fix every `prefix_binding_mismatch` entry. Then keep the conversation history append-only.